A regulatory affairs manager supplied her company's own protocol outline earlier in the project and wants to check that the treatment sections will follow it. With the clinical-trial-protocol skill in the anthropics/healthcare repository, the place to look is `waypoints/intervention_metadata.json`. Its `protocol_template` field holds the path of the protocol template, which can be either `assets/[name].md` or a user-provided path. Step 3 of the skill reads the file at that path, focusing on Sections 6-7. A second field, `template_source`, says whether the template is `"directory"` or `"user_provided"`, but it is for logging and debugging only. She should therefore confirm that `protocol_template` points to her file, since that path determines which template Step 3 reads, while `template_source` merely records where the template came from.